Birdwatchers chat with an identification app that sometimes forces Claude to call a species database and sometimes lets it decide. To keep requests small, the app also deletes older photos from the history. The developer worries that each of these moves discards the large field guide in the system prompt.

The field guide is safe. Claude prompt caching stores a prefix in three levels (`tools`, `system`, `messages`), and both actions touch only the last one. Changing the `tool_choice` parameter affects message blocks alone. Adding or removing images anywhere in the prompt likewise invalidates the messages cache. The tools and system caches remain valid in both cases.

A `cache_control` breakpoint at the end of the system content gives the field guide its own cache entry, which survives these changes. To preserve the cached conversation too, the app should hold `tool_choice` steady and stop pruning photos.